No coroutines appear in Anthropic's Python example of a driver for Claude's browser use tool (beta toolset). The class that operates the browser defines `def navigate`, `def screenshot`, `def left_click`, and `def close` as ordinary synchronous methods, and the program creates its client with `Anthropic()`:

```python
def screenshot(
    self, context: BetaToolsetCallContext, input: BetaBrowserScreenshotInput
) -> BetaScreenshotResult:
    data = self.backend.png_base64(input.tab_id)
    return BetaScreenshotResult(data=data, media_type="image/png")
```

Its TypeScript counterpart works with Promises. The three actions carry the modifiers `protected override async`, and shutdown has the signature `override async close(): Promise<void>`.